**Q: I figured the identity token only matters for the first handshake with Anthropic, so my provider returns a stored Okta JWT forever. Anything wrong with that?**

Yes, because the provider is not a one-time hook. In Workload Identity Federation (WIF), the Okta JWT is exchanged for an Anthropic access token that is short-lived. Where the Anthropic SDK's identity token option takes a provider (in Python, the function passed as `identity_token_provider`), the SDK calls it each time that Anthropic access token gets close to expiring.

Your provider should return a fresh Okta token on each of those calls instead of holding one indefinitely. The simple fix is to move the POST to Okta's `/v1/token` endpoint inside the provider function, so every invocation requests a new token and returns it.